Searching code samples, retrieving a whole article, and searching the documentation itself are the three things a client can do with Microsoft's official docs through one remote MCP server. The fetch action returns a complete article. These capabilities belong to the Microsoft Learn MCP Server, which appears in the Claude marketplace under the plugin name Microsoft Learn.